**Part 4, "Materials", of `/law-student:cold-start-interview`**

"Materials" is Part 4 of the `/law-student:cold-start-interview` skill in Anthropic's claude-for-legal law-student plugin, budgeted at 3-5 minutes. It collects the seed documents, meaning the student's own study materials, that four other skills draw on. `/law-student:outline-builder` takes the student's format and depth. `/law-student:exam-forecast` takes professor patterns from past exams. `/law-student:legal-writing` takes the student's writing voice from graded essays, and `/law-student:irac-practice` takes feedback patterns.